At a car dealership, an agent asks the dealer's own system for trade-in valuations. The backend replies only after it is told that the agent is waiting. Some valuation requests now sit unanswered, and no such notification ever came.

The agent uses async tools in a Claude Managed Agents session. With async tools, a call can wait for the developer's answer while the session remains in the `running` status. The webhook `session.status_idled`, which reports an agent awaiting input, might therefore not fire for that call, and a backend that depends on it can miss the request.

The dealership's backend should listen on the session's event stream instead and answer tool calls as they arrive there. Webhooks, a beta feature on the Claude API and Claude Platform on AWS, remain suited to major state changes.